Position in the Model Context Protocol (MCP) review queue for Specification Enhancement Proposals (SEPs) depends on roadmap alignment first, with the date a proposal became ready for review coming second. Release managers set that order, and they post each meeting's agenda and proposal links 2 weeks ahead. Core Maintainers take up `in-review` SEPs starting 6 months before a release and ending at the soft freeze date, a period known as the release cycle's review window.